**Two tool names missing from the picker**

An administrator at a publishing house wants to stop Claude from starting separate sessions for tasks. He opens the Enterprise Admin Console for Claude Desktop on third-party (3P), scrolls through the tool picker, and finds nothing that matches.

The separate sessions are called nested sessions, and the picker doesn't list their tools, `mcp__ccd_session__start_session` and `mcp__ccd_session__hand_off_to_session`. The picker in the in-app configuration window omits them as well. In both places, the method is to add the two names to `disabledBuiltinTools` in the full configuration and import that configuration as JSON.

The console needs extra care, because an import there replaces the existing configuration. He should start from the current configuration, add the two names, and import the whole result. A file that holds only the new key would take the place of everything already set.